**Q: I figured every cloud has the same Claude web search versions. Can I use `web_search_20260209` on Google Cloud or Microsoft Foundry?**

The versions differ by offering. Claude Models on Google Cloud (Google managed) and Microsoft Foundry (hosted on Azure) provide web search through the Messages API, but only the basic tool, `web_search_20250305`. They don't have dynamic filtering, the feature added in `web_search_20260209` that lets Claude 4.6 and later models and Claude Mythos Preview filter results with code before those results enter the context window.

Microsoft Foundry (hosted on Anthropic) is listed separately: web search is available there through the Messages API on all models, and its listing does not carry the basic-only restriction. Confirm how your Foundry deployment is hosted before picking a version. On Azure-hosted Foundry or Google-managed Google Cloud, use `web_search_20250305`.